# Questions from new users of the Claude in Chrome extension

**Where do my side panel conversations go?**
When the side panel runs as a Claude Cowork session, each one is saved in your history like any other Cowork session. That applies on Max, Ultra and Team, on Pro as the rollout arrives, and on Enterprise once an admin enables it. Sessions are attached to your Claude account instead of the machine, so you can resume on the web, in Claude Desktop or on Claude Mobile.

**Do my skills work there?**
In the Cowork side panel, skills, plugins and connectors act just as they do in Cowork on desktop. A skill saved in the panel is runnable from any surface.

**Why can't I find recorded workflows?**
Only the classic side panel, the previous version, offers them. Open the panel, click the three dots in its upper right corner and select "Switch back to classic." You can do this whenever you like.

**How does Claude get my attention?**
The required `notifications` permission lets it alert you when a task ends or needs action, and `offscreen` lets it play a sound.

**What are `alarms`, `storage`, `sidePanel` and `downloads` for?**
In order, they let Claude run scheduled tasks at times you choose, save your preferences, appear beside the page, and download and open files from websites at your request.

**Two permission names look technical. What do they do?**
With `declarativeNetRequestWithHostAccess`, the extension identifies itself to Anthropic's servers so that Anthropic can understand its use and troubleshoot problems. The `nativeMessaging` permission will let it integrate with Claude Desktop or Claude Code on your computer after Anthropic enables that capability.